A stored activity is the only trigger that a Security posture detection rule should use. Rules in a security information and event management (SIEM) system ought to fire when a matching Compliance API Activity Feed activity is present, and never because one is absent. An unstored activity has two possible explanations: it is late, or the change is one that the feed does not record. Comparing stored events against current Security posture results is a separate check.